# Review comments on a proposal to adopt a Claude Code plugin

**Proposal under review:** "The plugin comes from a community marketplace, so its commit is pinned. We read the files last week. We'll install it now, decide later whether to switch it on, and treat the review as finished."

**Comment 1: name the marketplace.** A marketplace is the catalog Claude Code fetches a plugin from, and the community tier has three names: `claude-community`, `claude-plugins-community`, and `healthcare`. Please state which one this is, because the pinning claim concerns one of them.

**Comment 2: confirm the pin.** The `claude-community` catalog pins a plugin to a commit SHA for nearly every entry, which leaves room for entries with no pin. For a pinned plugin, Claude Code refuses to install a different commit. Verify that this entry has a SHA and that it is the commit we read.

**Comment 3: "install now, enable later" is not the default.** Claude Code enables a plugin as part of installing it. The plugin stays off only if its manifest or marketplace entry sets `defaultEnabled: false` and the user has not enabled it. Check both places, or postpone the installation until we have decided.

**Comment 4: last week's reading can go stale.** If auto-update is on for the marketplace the plugin was installed from, Claude Code updates the plugin in the background, and the reviewed files can change on disk. Auto-update is switched on or off per marketplace, so the proposal should record which setting we will use for this one.

**Status:** changes requested.